**Troubleshooting: construction errors versus 403 responses on Claude Platform on AWS**

Claude Platform on AWS, the Anthropic-operated route to Claude through AWS, produces two setup failures that are easy to confuse. The point at which the error appears tells them apart.

*Symptom: the SDK client throws as it is created, for example at `AnthropicAWS()` in Python.* A required value is missing, either the region or `workspace_id`. Nothing has gone over the network yet, so IAM permissions are not the cause. Confirm that `AWS_REGION` and `ANTHROPIC_AWS_WORKSPACE_ID` are set in the process environment, or pass the values to the constructor. Neither is filled in by default.

*Symptom: a request comes back with status 403.* The call arrived at the server. An absent workspace ID would have stopped the SDK client earlier, so look at two other causes:

- The `workspace_id` is present but wrong. This value routes calls to your Claude workspace, so compare it against the workspace you meant to use.
- The principal, meaning the AWS identity making the call, lacks an IAM action that it needs.

To investigate the second cause, work out which credentials the client picked. It tries explicit constructor arguments first, then `AWS_ACCESS_KEY_ID`, `AWS_SECRET_ACCESS_KEY` and `AWS_SESSION_TOKEN` from the environment, then the shared profile, and last an assumed role or instance metadata. Leftover environment keys therefore outrank the shared profile and the instance's role, and the calling identity may differ from the one that was granted access.